The developer behind a ski resort's booking helper wants to switch off its link to a private inventory server over the summer and switch it back on in November. In the Claude Console she finds **Archive** in the link's row menu and wonders whether it works as a pause button.

It does not. The link is an MCP tunnel, a research preview feature of Claude Platform that carries traffic to MCP servers in a private network. Archiving an MCP tunnel is permanent and cannot be undone, and the tunnel stops accepting connections immediately.

If she archived it, November would mean creating another tunnel with **New tunnel**, which gets an automatically assigned domain of the form `abcd1234.tunnel.anthropic.com`. That tunnel would need a registered CA certificate before accepting connections. She should therefore keep the existing tunnel and reserve **Archive** for one that she is finished with for good.